**`toolPolicy` settings that limit HTML publishing to SharePoint**

`toolPolicy`, in the local Microsoft 365 connector's `managedMcpServers` entry, offers two ways to limit how Claude publishes HTML pages on SharePoint sites, an ability of Claude Desktop 19.9903.0 or later. Setting both `sharepoint_upload_file` and `sharepoint_update_file` to `"ask"` makes Claude ask before it publishes:

```json
{
  "toolPolicy": {
    "sharepoint_upload_file": "ask",
    "sharepoint_update_file": "ask"
  }
}
```

Setting `sharepoint_get_lists` to `"blocked"` stops publishing while Claude can still save files, and it also takes away the SharePoint list tools.